**A teammate swears the password field in Zoom's Client View has an odd capital letter in the middle. Is that real or a typo in our code?**

Your teammate is right. In Client View, the full-page meeting interface of the Zoom Meeting SDK for Web, the meeting password parameter is spelled `passWord`, with a capital W. It goes in the payload handed to `ZoomMtg.join()`, next to the signature, meeting number and user name:

```javascript
const joinPayload = {
  signature: signature,
  meetingNumber: meetingNumber,
  userName: userName,
  passWord: passWord,
  success: (res) => console.log('Joined meeting'),
  error: (err) => console.error('Join failed:', err)
};
ZoomMtg.join(joinPayload);
```

The Client View skill in the partner-built Zoom plugin (anthropics/knowledge-work-plugins) calls out the capital W in its overview table, so leave that spelling as it stands.